Farah's bookkeeping agent already hands receipts to a helper agent, using the `coordinator` type of `multiagent`. On tricky reconciliations she wishes the lead could ask another model for an opinion partway through its turn, and she has been pasting such cases into a second chat by hand.

A `coordinator` roster in Claude Managed Agents (beta) can include an advisor entry: a model that the session's primary thread may consult mid-turn. Only one is allowed per roster, and it occupies the roster name `anthropic.advisor`. Its `model` must be a Claude model ID permitted as an advisor for the agent's own model.

```json
"multiagent": {
  "type": "coordinator",
  "agents": [
    "RECEIPT_AGENT_ID",
    {"type": "advisor", "model": "ADVISOR_MODEL_ID"}
  ]
}
```

She swaps in real IDs and sends `POST /v1/agents` with `anthropic-beta: managed-agents-2026-04-01`. Anthropic recommends `multiagent_20261001`, which has its own `advisor` member, instead of `coordinator`.